**Code review: base64 screenshots in an agent loop**

*Context:* a Python agent calls `claude-opus-5-6` on the Claude API over many turns and adds a screenshot to its history at each step with this block:

```python
{
    "type": "image",
    "source": {"type": "base64", "media_type": "image/png", "data": image1_data},
}
```

**Comment 1: the block is valid, but it grows the payload.** The shape is correct for a base64 image, placed in a user message's `content` list for `client.messages.create`. The trouble is repetition. An agentic workflow resends its full conversation history with each request, so every earlier screenshot travels again, byte for byte, on every turn. Request size and latency can climb significantly as the conversation lengthens.

**Comment 2: switch to the Files API.** That API stores an uploaded file and returns a `file_id` that messages can cite. Upload each image once and keep only its identifier in the history, and payloads stay small regardless of the image count. Here is the pattern with a JPEG:

```python
import anthropic

client = anthropic.Anthropic()

with open("vision-example.jpg", "rb") as f:
    file_upload = client.files.upload(file=("vision-example.jpg", f, "image/jpeg"))

message = client.messages.create(
    model="claude-opus-5-6",
    max_tokens=1024,
    messages=[
        {
            "role": "user",
            "content": [
                {
                    "type": "image",
                    "source": {"type": "file", "file_id": file_upload.id},
                },
                {"type": "text", "text": "Describe this image."},
            ],
        }
    ],
)
print(message.content)
```

Open the file in `"rb"` mode, and pass the name, the file object and the media type as a tuple. The identifier is read from `file_upload.id`.

**Comment 3: check deployment plans.** This change works on the Claude API. A deployment on Amazon Bedrock or on Claude Models on Google Cloud (Google managed) would have to keep the original form, since those platforms take only base64 sources.